**I set `CLAUDE_ASYNC_AGENT_STALL_TIMEOUT_MS`, so my Claude Agent SDK subagents now have a maximum run time. Correct?**

That setting does something different. `CLAUDE_ASYNC_AGENT_STALL_TIMEOUT_MS` configures a stall watchdog, which fires when a subagent stops producing output. It is not a deadline on total runtime, so it does not limit a subagent that keeps producing output. The Claude Agent SDK has no per-subagent wall-clock deadline in TypeScript or Python. To bound a subagent's work, set `maxTurns` in its `AgentDefinition`, the definition of that subagent, which caps how many turns it takes.